**Q: Honestly, using AI for my classes makes me wonder what I still bring to the table. Does the Claude Academy student course say anything about that?**

It does. The AI Fluency for Students course on Claude Academy holds that your humanity, meaning your specific talents, experiences and perspectives, remains uniquely valuable and irreplaceable. One of the key takeaways of Lesson 5, "Being the human in the loop," adds that your human insight, judgment and care remain irreplaceable too.

The same lesson describes your role as the decision-maker who steers AI interactions with judgment, creativity and ethics. You decide what to ask, evaluate whether the outputs make sense, and bring your values to every interaction.